**Q: Zoom Contact Center SDK on Android works on some screens of my app and not on others. Why?**

Late initialization is the cause named in the Contact Center Android troubleshooting guide, which belongs to the Zoom plugin, a partner-built Claude plugin in the anthropics/knowledge-work-plugins repository. The guide lists this symptom as "SDK Works Inconsistently Across Screens" and attributes it to the SDK being initialized too late.

Its fix is to initialize the SDK in `Application.onCreate`. Find where your app currently sets up the Zoom Contact Center SDK, and if that happens at some later point, move the initialization into `Application.onCreate`.